**I'm writing the parser for `prompts/list` responses in my MCP client. I assumed the result is just an array of prompts. Right?**

There is more to it. In Model Context Protocol (MCP) specification version 2026-07-28, the example `result` is an object, and the `prompts` array is one of five fields. Here is its shape, with the array trimmed to one minimal entry:

```json
{
  "resultType": "complete",
  "prompts": [{ "name": "code_review" }],
  "nextCursor": "next-page-cursor",
  "ttlMs": 600000,
  "cacheScope": "public"
}
```

Besides `"resultType": "complete"` and `prompts`, the object carries `nextCursor`, the cursor for the next page, since `prompts/list` supports pagination. The remaining two are caching fields, because the operation supports caching as well: `ttlMs` and `cacheScope`. The values 600000 and "public" are the ones used in the specification's example.